In Anthropic's Small Business plugin, the cash-flow-snapshot skill instructs Claude to offer monthly scheduling a single time, and to do so after delivering a forecast that the business owner found useful. The suggested wording is:

```
Want this monthly, a few days before month end? That's when it's most useful,
and it's the same forecast you just got.
```

The offer proposes the same 30/60/90-day forecast on a monthly repeat.